**Q: I'm cleaning up a draft built on the anthropics/healthcare clinical trial protocol template. I assume all the italic text goes, and its footnotes too?**

That's right. In FDA-Clinical-Protocol-Template.md, the template used by the clinical-trial-protocol skill, italics mark instruction/explanatory text, and the template says it should be deleted along with any footnotes attached to it.

Read it before removing it, because it describes the content each section should include and notes when a section should be left blank. Many headings, for example, carry the instruction "No text is to be entered in this section; rather it should be included under the relevant subheadings below." Under such a heading, you delete the italic line and put your material in the subheadings.